`delta.type` is where the wire format of Claude Managed Agents live previews visibly departs from Messages API streaming. Preview text, sent while the model generates, comes inside `event_delta` events, and the nested delta type is `content_delta`:

```json
{"type": "event_delta", "event_id": "sevt_01abc...", "delta": {"type": "content_delta", "index": 0, "content": {"type": "text", "text": "Here is the summary"}}}
```

The Messages API uses `content_block_delta` instead, so an accumulator written for it must be adapted first.